Farah, a data engineer, sent a tidy patch to a Model Context Protocol (MCP) SDK and came back the next morning to find it closed. She had copied the routine that worked on a different MCP project and had not claimed any ticket first. Contribution rules are not shared across MCP SDKs and tools: each repository sets its own, and some close pull requests that have no assigned issue. The first step is therefore to read the contributing guide of the repository in question. If a repository has no guide, Farah asks in its Discord channel, such as `#python-sdk-dev` for the Python SDK. When the guide requires assignment, she picks or opens an issue, asks to be assigned to it, and only then opens her pull request.